`tool_info.type` classifies each tool in an Inference hooks tool call frame, which Claude Enterprise organizations receive at their AI security server. It has these values:

- `"platform"`: the Claude API runs the tool while serving the request.
- `"application"`: Anthropic runs it as part of the application that made the request.
- `"third_party"`: it lives on a server Anthropic knows of, such as a connector or an MCP server. Anthropic has not necessarily vetted that server.
- `"client"`: any other tool, usually one run by the application calling Claude.